**What follows us from our current Anthropic organization to Claude Models on Google Cloud (Anthropic managed)? I assumed our API keys and uploaded files would still work.**

Neither comes along. API keys, workspaces, and Claude Console settings don't carry over to the new organization for Claude Models on Google Cloud (Anthropic managed). For access, grant IAM roles on the Google Cloud project instead of creating API keys. Workspaces have to be recreated.

Stored resources remain where they are: files, skills, batches, and Claude Managed Agents resources all stay in the existing organization. List the ones your code depends on and plan for them before you move a workload.